**Decision guide: Agent SDK, Claude Code CLI, Client SDK, or Managed Agents**

Four Claude tools overlap enough to be confused. They differ in who runs the agent, what comes built in, and how you reach it. These questions separate them.

*Will a person be working at a terminal?* For interactive development or a one-off task, use the Claude Code CLI. It is the terminal interface, built for daily interactive use.

*Should Anthropic host the agent?* Use Managed Agents, a hosted agent harness that runs the agent loop and is configured through the Claude API. Its sessions live in an Anthropic-managed cloud sandbox or in a self-hosted sandbox on your own infrastructure. You reach it from the SDK for your language, the `ant` CLI, or the REST API.

*Do you want direct API access from your code?* Use the Client SDK, which calls the Claude API from any of the client SDK languages. The tool loop is yours to write, unless you let the client SDK's tool runner drive it. That tool runner is in beta.

*Do you want Claude Code's agent inside your own application, in a process you operate?* Use the Claude Agent SDK if the application is written in Python or TypeScript. It is a library that runs the Claude Code binary and brings capabilities such as built-in tools, permissions, sessions, and hooks.

*Do you want that same agent loop from some other language?* Run the Claude Code CLI as a subprocess, passing the `-p` flag and `--output-format json`.